**Q: What's `thinking_mismatch_allowed`? Three of them showed up in a response that otherwise looked fine.**

Those entries mean three of the `thinking` blocks you replayed failed the Claude API's preserved-thinking check, yet the request got no error. The check requires each block's `signature` to match the system prompt, tool set and earlier messages it was produced under, so something in your history changed before those blocks.

You get one entry per failed block, and they appear when the request carries the `thinking-binding-controls-2026-08-01` beta header alone, with no `prefix_mismatch_behavior` field. On Claude Fable 5.1, Claude Opus 5.5, Claude Sonnet 5.5 and Claude Haiku 5.5, an error-free result like this one promises nothing about later requests, which might get a 400.